**My manager asked me to explain "context window" for our Claude project in plain words. How would you put it?**

Try this: the context window is all the text a Claude model can refer to while it writes a response, and the response being written is part of that text. It acts as the model's "working memory."

Then head off the usual mix-up. The window is not the large body of data the model was trained on; that is a different thing. In a Claude API conversation, the window holds the conversation history plus the new output Claude generates, and a larger one lets the model take on longer and more complex prompts.